A negative overdue figure, or expenses shown as zero while real expense rows exist, can come from QuickBooks summary objects, according to Anthropic's small-business plugin. The first happens because vendor credits are netted into the buckets of the accounts payable (AP) aging summary, and the second appears in the profit and loss (P&L) summary. The prescribed remedy is to add up the rows or use the detail call. Before quoting any such total, Claude is told by the `month-end-prep` skill to read `../../shared/quickbooks-report-traps.md`.